**Reply to an access request: "Please give my deployment role the worker policy"**

Thanks for the request. You asked for `AnthropicSelfHostedEnvironmentAccess` so that your deployment role can check the work items in an environment on Claude Platform on AWS. I am declining it, because a narrower AWS IAM action covers what you described.

That managed policy includes `aws-external-anthropic:ProcessEnvironmentWork`. A self-hosted sandbox worker uses this action to poll for work items, acknowledge them, send heartbeats, stop them and post results. It belongs only on principals that run self-hosted environment workers, and your role does not run one.

The work-item routes are divided between two actions:

```text
GetEnvironment
  GET  /v1/environments/{id}
  GET  /v1/environments/{id}/work
  GET  /v1/environments/{id}/work/{work_id}
  GET  /v1/environments/{id}/work/stats

ProcessEnvironmentWork
  GET  /v1/environments/{id}/work/poll
  POST /v1/environments/{id}/work/{work_id}
  POST /v1/environments/{id}/work/{work_id}/ack
  POST /v1/environments/{id}/work/{work_id}/heartbeat
  POST /v1/environments/{id}/work/{work_id}/stop
```

Everything in your ticket sits in the first group, so I will allow `GetEnvironment`.

You also argued that the worker policy would be harmless because your role already carries a deny on `Create*`, `Update*`, `Delete*` and `Archive*`. None of those four patterns matches `ProcessEnvironmentWork`, so the role would be able to acknowledge and stop work items. `RotateWebhookSecret` has a similar gap: `Create*`, `Update*` and `Delete*` all miss it, and a deny made only of those patterns leaves webhook secret rotation allowed.

If you want the role shut out of every write route under `/v1/environments`, the deny needs five actions: `CreateEnvironment`, `UpdateEnvironment`, `ArchiveEnvironment`, `DeleteEnvironment` and `ProcessEnvironmentWork`. A deny on `aws-external-anthropic:Delete*` alone is not enough, since it does not even block `ArchiveEnvironment`.